**Organizing Google Drive with Claude in Chrome**

A Google Drive that has been in use for years tends to fill with unsorted downloads, documents shared by other people, old project folders and stray screenshots. Claude in Chrome can take over the sorting. It scans the files, builds a folder structure, moves files to where they belong, and flags duplicates and old files for review. The owner approves the changes and no longer handles each file.

Claude in Chrome is a browser extension, available to all paid subscribers. It operates Google Drive through the browser, in the same interface that a person would use. Claude can see the files, create folders and move items, and none of this involves downloading or uploading anything.

Setup is short because the extension relies on the Google Drive login that the user already has. There are no API keys to create and no integrations to connect. The user installs the extension, opens Google Drive in Chrome, and logs in before giving Claude the task.

When the sorting is done, Claude reports three things: what it organized, what it moved, and what needs a decision from the user before it goes further. The last group typically holds sets of duplicate files, old files that might be worth archiving, and files that Claude could not categorize, such as a blank untitled document or a scan whose content it could not determine. In one sample run, the report opened with a summary of 847 files sorted, 12 folders created and 23 items awaiting review.